# Troubleshooting: I Can't Find Claude Cowork

**Symptom:** You want to hand a multi-step task to Claude Cowork, Claude's agentic mode for knowledge work, but you don't see where to start it.

**Look in the message box.** On desktop, web and mobile, chat and Cowork share one home. Select "Cowork" in the message box and describe your task. Selecting "Chat" returns you to a regular conversation.

**If the box shows neither "Chat" nor "Cowork".** When those two options have disappeared, you have the new Claude experience, which combines chat and Cowork, and some steps may look different. It is rolling out to Pro, Max and Ultra plans. Team plans (in beta) and Enterprise plans get it where **Chat and Cowork unified** is turned on.

**Check your plan against the surface.** Cowork is a paid-plan feature, and the conditions differ by where you open it:

| Surface | Who has Cowork |
|---|---|
| Claude Desktop for macOS, Windows and Linux (beta) | All paid plans: Pro, Max, Ultra, Team, Enterprise |
| Web and Claude Mobile | Pro, Max, Ultra and Team (in beta on Team); Enterprise when an owner enables it |
| Claude in Chrome side panel | All paid plans; on Enterprise, an owner must enable Claude in Chrome and Cowork in the cloud |

An Enterprise member who has Cowork on desktop but not on web or mobile should ask an owner to enable it. The desktop app can be downloaded or updated at claude.com/download.

**If you are in Chrome.** The Claude in Chrome side panel doesn't ask you to choose a mode, because opening the panel starts a Cowork session directly.